`message.uuid` is an attribute on Claude Code's OpenTelemetry events that holds the UUID of the message as persisted in the session transcript, the `~/.claude/projects/*/*.jsonl` files. It appears on `assistant_response`, on `api_response_body` (Claude Code v2.1.274 or later), and on `user_prompt` except for command dispatches, which can produce zero or many messages. On `api_response_body`, and on an `assistant_response` event without a `tool_use_id`, the value identifies the response's final transcript entry, which the next turn's `parentUuid` chains from. The transcript format is internal to Claude Code and changes between versions.